`xhigh` and `max` are effort levels, set through `output_config.effort`, the main control for how much Claude Opus 5.6 thinks. Either level changes what compaction needs. Compaction, a beta feature that has the model summarize a long conversation, normally calls for a `max_tokens` of at least 16,000. At these two levels, set it to at least 64,000 and stream the response.

```json
{
  "max_tokens": 64000,
  "output_config": { "effort": "xhigh" }
}
```